**A home-grown Dockerfile on Fargate**

Lucía's team builds every container from its own Dockerfile template. She is packaging Claude apps gateway, the private endpoint that carries Claude Code sessions to Amazon Bedrock, for Amazon ECS on Fargate, and asks where the settings file and passwords should go.

In Anthropic's AWS example they travel separately on ECS. The image build copies the filled-in `gateway.yaml` to `/etc/claude/gateway.yaml`. The example bundle's Dockerfile already does so, and her own Dockerfile must copy the file to that same path. The three secrets stay in AWS Secrets Manager, and the task definition injects them as environment variables:

```json
"secrets": [
  { "name": "GATEWAY_JWT_SECRET",   "valueFrom": "<gateway-jwt-secret ARN>" },
  { "name": "OIDC_CLIENT_SECRET",   "valueFrom": "<gateway-oidc-client-secret ARN>" },
  { "name": "GATEWAY_POSTGRES_URL", "valueFrom": "<gateway-postgres-url ARN>" }
]
```

She treats the setup as a working example to adapt, since it is not a supported production deployment.